**Q: My MCP client and a server both advertise the same identifier for a Beta extension. Safe to assume we're compatible?**

No. Under SEP-3392, the Model Context Protocol's Extension Lifecycle process (created 2026-09-25), Experimental and Beta extensions keep the same identifier when they make a breaking change. The identifier therefore carries no compatibility promise between revisions, and two peers naming the same extension may have implemented incompatible versions of it.

Extensions at these two stages SHOULD prefer additive changes over breaking ones, such as new optional fields or capability flags in the extension's settings object. That is a preference, and breaking changes remain allowed. To detect a mismatch, check the `revision` string that an extension SHOULD add to or increment in its settings object after a breaking change.